**A Study's Data from Go-Live to Archive: A Timeline**

The clinical-trial-protocol skill in Anthropic's anthropics/life-sciences repository sets out monitoring and data-handling milestones that can be placed along the life of a study.

**In the protocol draft.** Claude is told to name the electronic case report form (eCRF) system, with "Medidata Rave" and "REDCap" as examples, or to state "TBD". Sites reach the system through a secure web browser with role-based access.

**Before go-live.** The database undergoes user acceptance testing.

**Before the first participant is enrolled.** The site initiation visit is held.

**After each participant visit.** Data are entered within [X] days, a placeholder whose example value is 3-5 business days. Query responses also have an [X]-day placeholder, with 5 business days as the example. Automated queries flag missing or inconsistent data, monitors generate manual queries during monitoring visits, and the site either corrects or explains before a monitor or data manager closes the query.

**Throughout the study.** Periodic monitoring visits are spaced according to risk and enrollment rate. Low-risk studies are visited semi-annually or annually, moderate-risk studies quarterly or semi-annually, and high-risk studies monthly or quarterly.

**After the last participant completes the study.** The close-out visit takes place.

**Once all queries are resolved and monitoring is complete.** The database is locked for analysis.

**Retention.** According to the skill, ICH-GCP sets a minimum of 2 years after the last approval of a marketing application, or longer per local regulations. For devices it cites 21 CFR 812.140, with 2 years after the investigation is terminated or concluded. For drugs it cites 21 CFR 312.62, with 2 years after the marketing application is approved or 2 years after the investigational new drug application (IND) is closed. The sponsor specifies the exact period, typically 15-25 years.